**One all-powerful token pasted everywhere**

Mei maintains several open-source projects. She has one personal token that reaches her whole code-hosting account, and she has pasted it into three local Model Context Protocol (MCP) servers because it was quick.

A leak from any of those servers would expose the entire account, and revoking the token would break all three. Each local MCP server should instead get its own token with the smallest scope that works. For the server that triages issues on one project, that means a fine-grained access token limited to that one repository, not the account-wide token. A leak is then contained and revocable.

Mei issues three narrow tokens and supplies each through that server's per-server configuration in her MCP client. A personal broad-scope token should never be reused across servers.